**Q: I'm in sales, not legal. If the commercial-legal plugin says my NDA is GREEN, I assume I can just go ahead and get it signed?**

Not straight away. Before moving past GREEN to signature, the nda-review skill in Anthropic's commercial-legal plugin (claude-for-legal repository) tells Claude to read `## Who's using this` in `~/.claude/plugins/config/claude-for-legal/commercial-legal/CLAUDE.md`. If your Role there is Non-lawyer, Claude stops at a gate and says:

> This step has legal consequences (countersigning an NDA binds the company). Have you reviewed this with an attorney?

The skill instructs Claude not to proceed past this gate without an explicit yes. If you answer no, Claude prepares a brief for you to take to an attorney instead.